`qty_ok2` made sense to the developer when he named the metric. Now the estimator at the construction firm, who has to judge the Claude-powered materials-quote tool, stares at it in the eval report with no idea what was measured.

The metric panel above the Eval table in the claude-api skill's full eval report viewer (`build-report.mjs`) should read cleanly without explanation. A cryptic metric id needs a `label`, a readable name, such as "Quantities correct" for this one.

Report problems like this are fixed in `_state.json` or in the runner's `grade` output, and the report is then rebuilt:

```bash
node "<base directory>/shared/evals/report/build-report.mjs" .claude/hillclimb/<flow>/
```

Here `<base directory>` is the "Base directory for this skill" shown when the skill loads. He rereads the panel in the new `report.html` as a newcomer would before sending it on.